**Isn't the CMS Coverage connector in Claude really just for doctors and billing departments? I'm at a DME supplier.**

It fits your work too. Durable medical equipment (DME) suppliers can look up Local Coverage Determinations (LCDs, regional Medicare policies) by geographic region for equipment like wheelchairs, oxygen systems and CPAP devices.

Several other non-billing groups also have a use for it. Policy researchers can compare how LCDs vary between regions and track national coverage decision-making. Medical affairs and market access teams can research the coverage landscape for devices, procedures and treatments. Clinical trial investigators can verify Medicare coverage of procedures and services used in research protocols. For all of these users the limit is the same: Medicare Part B only, with no Part A or Part D.